A language-tutoring app streams Claude's replies, extracts structured quiz items and runs long tool-using sessions. Its developer wants to know which call styles need attention before moving the `anthropic` Python SDK from 0.x to 1.x.

No method was restructured in 1.x, but three call patterns in an app like this are affected. One is `messages.parse(stream=...)`, found by looking for `.parse(` calls that pass `stream=`. Another is client-side compaction in the tool runner, which shows up as `compaction_control`. The third is an `isinstance(` check against `Stream` or `AsyncStream` that is aimed at message streams.

```bash
rg -n -F -e ".parse(" -e compaction_control -e "isinstance(" src/
```

The search is broad, so he filters the results. Uses of `urllib.parse` or a pydantic `.parse_obj` elsewhere in the app are unrelated, and so are `isinstance(` checks against other types.